The scaffold density cap in the English language arts rules of Anthropic's `k12-lesson-differentiation` skill limits embedded scaffolds to 1–2 per task, and it counts only one category of support. Embedded scaffolds printed on every task, such as an organizer, a sentence support or an annotation cue, count toward it. Header-level features (a vocabulary box or sentence supports at the top of the page) are exempt, and so are teacher-side supports (read-aloud permission, conferring prompts and manipulatives).